**`UnsupportedMCPValueError` (Anthropic Python SDK)**

`UnsupportedMCPValueError` is the exception raised by the Anthropic Python SDK's Model Context Protocol (MCP) conversion functions. These helpers, such as `mcp_message`, `mcp_resource_to_content` and `mcp_resource_to_file` in `anthropic.lib.tools.mcp`, turn MCP types into Anthropic API types. The error signals that a given MCP value has no format that the Claude API supports. Examples of triggers are an unsupported content type, such as audio, and an unsupported MIME type. The helpers are available after `pip install anthropic[mcp]` on Python 3.10+.